**Q: I'm the operating partner who'd be reading the result. What lands on my desk after the `ai-readiness` skill runs?**

You get one page, structured for a portfolio review. The `ai-readiness` skill in Anthropic's anthropics/financial-services repository gives it five parts:

1. The top 5 opportunities across the portfolio, with owner and 30-day first step.
2. 2-3 replay playbooks, which hit multiple companies at once.
3. A one-line Go or Wait per company, with what unblocks each Wait.
4. A "What we're NOT doing" list.
5. Aggregate EBITDA contribution, split between Year 1 quick wins and Years 2-3 scale.

The "What we're NOT doing" list covers opportunities that looked good on paper but failed a readiness gate, which saves you from relitigating them every quarter.